# Decision Guide: Maintaining Skills Installed With the Legal Builder Hub

The Legal Builder Hub plugin, found in Anthropic's claude-for-legal repository, manages community legal skills after installation as well as before. The right action depends on the situation.

**You want to know whether a newer version exists.** Run `/legal-builder-hub:auto-updater`. It looks for updates to installed skills and shows the full diff, including any hook and MCP changes, before you decide. Versions are pinned to commit SHAs because tags are mutable. Approval is explicit and given one update at a time, and the README's security posture discussion states that no auto-apply mode exists.

**A skill is misbehaving and you may want it back.** Run `/legal-builder-hub:disable [skill]`. The skill goes quiet, its files stay in place, and you can re-enable it later.

**A skill should be gone for good.** Run `/legal-builder-hub:uninstall [skill]`, which removes it entirely.

**The skill came with a first-party plugin.** Neither command applies. Both `disable` and `uninstall` are limited to community skills installed through the hub, and they refuse to touch first-party plugin skills.

**You want the detailed procedure.** The `skill-manager` reference skill contains the uninstall, disable and re-enable workflows that those two skills use.

**You want to search more registries.** The registry list is kept in `~/.claude/plugins/config/claude-for-legal/legal-builder-hub/CLAUDE.md`, and it ships with `lpm-skills` as its only entry. Add registries that you trust by editing the file or through `/legal-builder-hub:registry-browser`.

**You are updating the plugin itself.** That same `CLAUDE.md` holds your configuration and survives plugin updates.